The synthesis phase of the asset-comps skill (Anthropic's anthropics/life-sciences repository) tells Claude to write its drug competitive map as paragraphs under headings, with tables for figures read side by side. Paragraphs containing no lists carry the analysis: the bottom line, the standard of care, competitive dynamics, and each competitor that the skill places at Level 1 or 2, apart from minor standard-of-care drugs. Tables carry comparisons across drugs on stage, efficacy, safety, dosing and timing. Citation works in tables as it does in prose, so each figure in a cell has its own source link.